Code review systems, debugging assistants, file format converters and automated documentation workflows can all be built by giving Claude direct access to a project's files. The same goes for a development tool or IDE integration in which Claude makes edits itself. On Claude Platform, the feature suited to these projects is the text editor tool, supplied in a Messages API request under the name `str_replace_based_edit_tool`. With it, Claude changes the code base directly instead of only suggesting changes.